**Session, weekly, and Fable limits on paid Claude plans**

The session limit, found on most paid Claude plans, resets every five hours, and the weekly limit resets once a week. Verified Ultra accounts are an exception and have no five-hour limit. Max and Ultra plans add a separate weekly limit for Fable, which also resets once a week. Usage credits, the pay-as-you-go option for working past these limits, have no effect on when any of them reset.